**Q: Am I right that the free version of Claude has Sonnet and Haiku but no Opus? And does paying change the context window?**

You're right about the models. Sonnet and Haiku are available on every Claude plan, including Free. Opus is available on every plan except Free, so it comes with Pro, Max, Ultra, Team and both Enterprise plans (self-serve and sales-assisted).

The context window, the amount of material a model can work with at once, has the same entry on Claude's pricing page for all seven plans: up to 1M, varying by model. The listing ties the figure to the model in use and shows no difference between Free and the paid plans.